**Q: New to this. Will sessions on my self-hosted runner auto-update Claude Code on their own? I'd like to know which version they run.**

They won't. By default, each session on a Claude Code self-hosted runner is a child process running the runner's own binary, and the runner turns off auto-update inside the sessions it spawns. Every session therefore runs the version you installed on the host or built into the image.

If you update Claude Code on the host, the change takes effect the next time the runner starts. The default doesn't hold when `--exec-path` or a `command` hook starts a different binary; sessions then run that binary's version. Self-hosted environments are in public beta on Team and Enterprise plans.